**Q: I'm new to this and want to know what I'd actually be reading. How is the earnings preview report from the S&P Global plugin organized, page by page?**

The template for the earnings-preview-beta skill, in the S&P Global plugin in Anthropic's anthropics/financial-services repository, divides the report into four parts. Page 1 is the cover and the thesis. Page 2 carries the consensus estimates, the themes to watch and recent news. Pages 3-5 hold the charts and tables, numbered sequentially as figures, under the heading "Financial & Competitive Analysis". The report closes with "Appendix: Data Sources & Calculations", which records where the reported values come from and how the calculated ones were derived.